# The `me` Keyword Across Zoom's Three OAuth App Types

In Zoom REST API paths, the word `me` can stand in for a `userId` or an `accountId`. Whether it is mandatory, forbidden or optional depends on the kind of app making the call. The Zoom Plugin's API Architecture reference compares three app types:

| App type | What `me` does | Rule |
|---|---|---|
| User-level OAuth | Resolves to the authenticated user | Must use `me` |
| Server-to-Server OAuth | Not supported | Must not use `me`; give a real `userId` or email |
| Account-level OAuth | Resolves to the user who installed the app | Either `me` or `userId` |

User-level and Server-to-Server apps follow opposite rules, so the same kind of request takes different paths in each:

```bash
# User OAuth app
GET /v2/users/me
GET /v2/users/me/meetings

# Server-to-Server OAuth app
GET /v2/users/{userId}
GET /v2/users/{email}/meetings
```

Account-level apps sit between the two. They accept both forms, but `me` there points at the person who installed the app, which differs from the user-level meaning of the authenticated user.

Breaking the user-level rule produces an invalid token error. When a request made with a user-level OAuth token puts a `userId` in the path, Zoom returns:

```json
{
  "code": 4700,
  "message": "Invalid access token, does not contain scopes."
}
```

Although the message speaks of scopes, the fix that the reference gives for this case concerns the path: replace the `userId` with `me`.